At 7500 tokens, by default, the Claude Cookbook's instant compaction demo begins writing its first summary of the conversation, even though the default compaction point of 12000 tokens is still some way off. That early start is what separates it from traditional compaction: the summary, called the session memory, is produced proactively on a background thread. In the recipe's Python class `InstantCompactingChatSession`, the threshold for this initial creation is the constructor parameter `min_tokens_to_init`.

```python
min_tokens_to_init: int = 7500,
```